**Q: A borderline comment keeps flipping between flag and block in my copy of the Claude Cookbook content policy enforcement notebook. I was about to add an exception to the rules. Good idea?**

Leave the rules and the rule engine alone. In "Content policy enforcement with Claude", Claude fills in typed fields using the field descriptions in the extraction schema as instructions, and the model-free engine only evaluates the result. A flipping verdict points to a fuzzy field, such as `promotional` on a new account's blog link. Sharpen that field's description, then re-run the evaluation against the labeled samples (`RUN_FULL_EVAL=1` runs all of them). Working this way confines the prompt engineering to something narrow and measurable: one field, one description, one number in a table.